Changing a fermentation tank's temperature at a craft brewery needs the head brewer's approval. The brewery's client applies the change, reports it to the agent and then sends the approval. The report comes back with a 400 error.

The order is the cause. In a Claude Managed Agents session (beta, header `managed-agents-2026-04-01`) with async tools, which let the agent continue while calls are open, a custom tool call whose `evaluated_permission` is `ask` needs two answers in sequence:

```text
user.tool_confirmation     the brewer's decision
user.custom_tool_result    the tool's outcome
```

Sending `user.custom_tool_result` ahead of `user.tool_confirmation` for such a call gets the 400 error. This is the only ordering exception. The client can otherwise send answers in any order, and it can send them while the session is `running`, so a quick gravity reading may be answered before an older tank call.